The server API key of a self-hosted Claude Managed Agents deployment reaches every environment in that deployment. Role holders have broad reach too: each caller with a role can run sessions in every environment. Such a session has whatever network and files the environment's workers can reach, workers being the programs that run the agent's shell and file tools in sandboxes. For this reason, give each trust level a deployment of its own, for example when you run both trusted and untrusted code.